A developer-tools company is building an admin console for its code-review agents. Release managers define, edit and retire agents, while support staff only browse them and look through earlier versions. The developer needs to know which AWS permissions each group requires.

Claude Platform on AWS maps the agent routes to five IAM actions under the `aws-external-anthropic` prefix:

| Action | Routes |
| --- | --- |
| `CreateAgent` | `POST /v1/agents` |
| `GetAgent` | `GET /v1/agents/{id}`, `GET /v1/agents/{id}/versions` |
| `ListAgents` | `GET /v1/agents` |
| `UpdateAgent` | `POST /v1/agents/{id}` |
| `ArchiveAgent` | `POST /v1/agents/{id}/archive` |

Support staff need `ListAgents` and `GetAgent`. The version history comes with `GetAgent`, since that action also covers the `/versions` route. Release managers need those two for browsing, plus `CreateAgent` to define an agent, `UpdateAgent` to edit one and `ArchiveAgent` to retire one.